**What to put in a vendor comparison request**

A request for a vendor comparison can tell Claude when the decision is due, who will read the result, what to compare and what to warn about. The comparison points might be base monthly costs and fees, onboarding timelines, contract lengths and terms, key feature differences and support options. The warnings might cover hidden fees, concerning contract terms and major feature gaps. This is the structure of the example prompt on Claude Academy, where a user choosing a payroll provider faces a Friday deadline and must present to a CFO.